To inspect by eye how single-cell datasets from different technologies have been integrated, one can plot the same UMAP three times in a row with different coloring. One panel shows the `system` label (such as 10x or Smart-seq2), another shows `cell_type`, and the last shows the expression of a marker gene, for example `CD3D`. Each panel is a `sc.pl.umap` call on its own axis:

```python
sc.pl.umap(adata, color="CD3D", ax=axes[2], show=False, title="CD3D Expression")
```

This three-panel assessment comes from the sysVI (System Variational Inference) reference of the scvi-tools skill, part of the bio-research plugin in `anthropics/knowledge-work-plugins`.